Standard prompt engineering and standard guardrail strategies may leave a complex Claude support deployment with room to improve, and the symptom suggests the next step. If a long context is making replies slow, consider retrieving relevant material with Retrieval Augmented Generation (RAG). If customers ask for real-time information, bring it in through tool use. If the concern is misuse, off-topic requests or unsuitable replies, strengthen the input and output guardrails. These are common options among the additional performance strategies, and others exist.